A platform engineer at an insurance company keeps an inventory of in-house plugins fetched from the Plugins API. He has been joining it to usage numbers with a hand-kept spreadsheet of names, which breaks often.

The rows of Get Plugin Usage (`GET /v1/organizations/analytics/plugins` in the Claude API, `read:analytics` scope) include `organization_plugin_id`. It holds the ID of the organization's own plugin that matches the row, and it is the same ID that the Plugins API uses, so it works as his join key. The value is null when no plugin of the organization matches or when the ID is unknown.

One warning applies to the joined numbers: usage reported for an ID may include other plugins that share the same name. A future API version will also move this ID to the `plugin_id` field.